Mei joined an open-source project and tried to start a cloud session on its repository with Claude Code on the web. GitHub refused access. She didn't know where the problem lay, and she was about to start clicking through settings pages at random.

Claude Code on the web has a direct route for this failure. In the Claude Code 2.1.359 release (January 5, 2027), it added a "See how to fix" button that appears when GitHub refuses a new cloud session access to its repository. Pressing the button opens a check of your GitHub access in settings. Mei clicks "See how to fix" and reviews the check to examine her access. The button is tied to a new cloud session that GitHub has turned away from its repository.